**`tools.py`: shared decision and audit document shapers**

`tools.py` in the claude-cookbooks `mongodb_on_cma` package does more than set up MongoDB Atlas. It also holds the shared decision/audit document shapers for Anthropic's cookbook "Fraud Review Agent with MongoDB Atlas and Claude Managed Agents". Two pieces of code use these shapers. One is the notebook's `record_decision` handler. The other is the AP2 module, `ap2_mandates.py`, which signs and verifies Agent Payments Protocol mandates.